The wait tool (`wait_20261101`) must have an entry in any Claude Messages API request whose `messages` include a running result or a late result. A running result is a `tool_result` block with `status: "running"`, and a late result is a further block sent afterward for the same call. The requirement continues after every async call has ended, since those blocks are still in the conversation. It's a rule of async tools, which Claude Opus 4.8 and newer models support.

```json
{ "type": "wait_20261101", "name": "wait" }
```